Dmitri, a mobile developer, opens Claude Code on the laptop he uses daily. The company's records server was there yesterday and is absent today, though the session otherwise works.

His organization delivers that MCP server with `managedMcpServers` (Claude Code v2.1.259 or later) through server-managed settings. His laptop holds a cached copy of those settings, but Claude Code treats this key differently: it holds back the cached value until the settings server confirms the settings for the session, and it waits for that confirmation before loading MCP servers. When confirmation fails, the session goes ahead without the provided servers.

Dmitri can check by running `/status`, which reports that the provided servers are withheld in this case. The behavior applies to delivery through server-managed settings. With gateway sign-in, the policy loads before the session begins and the wait doesn't occur.